**One of our long chats couldn't use a Claude message thread on turn 4. Is it worth testing again on turn 5?**

The hand-written Python pattern doesn't try again. With message threads on the Messages API (beta `message-threads-2026-08-12`), a conversation is marked unusable after `thread_unsupported_request`, or after `thread_not_found` right after a replay (a full resend into a new thread), and it stays unthreaded from then on. Each later turn still calls `client.beta.messages.create`, but sends `system` and your stored history plus the new messages, with neither the `thread` field nor the message threads beta:

```python
reply = client.beta.messages.create(
    model="claude-opus-5-6", max_tokens=16000, cache_control={"type": "ephemeral"},
    system=SYSTEM,
    messages=history + new_messages,
)
```